**`user_message_uuids`**

`user_message_uuids`, available in the TypeScript Agent SDK from v0.3.259, lists the `uuid` of every message you sent that Claude Code answered in a turn. Regular messages (those without `isSynthetic: true`) that Claude Code picks up while the turn is running are added to the result's list. The list is set on the result and on each reply frame that carries `user_message_uuid`. It always includes the `user_message_uuid` value and holds at most 64 entries.

```typescript
function answered(result: { user_message_uuids?: string[] }, sentUuid: string) {
  return (result.user_message_uuids ?? []).includes(sentUuid);
}
```